**Q: I don't have a proposal template at all. If Claude builds one I like with the proposal-builder skill, can the next one reuse that layout?**

Yes, if you agree to it. The proposal-builder skill in Anthropic's Small Business plugin tells Claude to offer to save the layout under two conditions: the owner had no template, and the proposal came out well. The offer is made once, and the skill's wording is:

```
Want me to save this layout as your standard proposal template? Next one would
start from it instead of from scratch.
```

When the owner says yes, Claude is told to store the layout so that later proposals match it.